Your research-paper collector keeps a list of transfers in flight and repeats the whole list on every result. With the browser use tool (`browser_toolset_20260801`), that is the wrong model: `state_changes`, the side-effect list in a `browser_state` block, isn't an inventory of downloads in progress. Report each event once.

A single block holds at most one entry per `download_id`, the identifier you assign to a download. When a small PDF starts and finishes during the same click, send only `download_completed` and skip `download_started`.

Failures need different timing. Never send `state_changes` on a result with `is_error: true`. If a paper finishes downloading while a navigation call is failing, hold the event and report it on the next successful result. When a result has no events to report, omit `state_changes`, because an empty array is rejected.